**Two results for one call, back to back**

A solar installer's quoting tool has Claude start a roof-shading simulation. In one conversation the history shows a "still running" result followed directly by the finished one, in separate messages, with nothing from Claude between them. The code always appends.

For async tools on the Claude Messages API, where a slow call gets a running result first and a late result afterwards, placement depends on the last message:

* When a response from Claude follows the last results, the new results go in a new `user` message.
* When no response follows them, the new results go into that same `user` message, and a newer result for a call replaces the older one there.

In the quoting tool's case, the finished simulation result takes the place of the running result with the same `tool_use_id`. Results for other calls in that message stay.